`makeNWSRequest` is the generic helper that fetches National Weather Service data in the Go Model Context Protocol (MCP) weather server. It builds a GET request with `http.NewRequestWithContext`, sets the `User-Agent` and `Accept: application/geo+json` headers, sends the request through `http.DefaultClient`, and decodes the JSON body into the type parameter `T`.

```go
func makeNWSRequest[T any](ctx context.Context, url string) (*T, error) {
	req, err := http.NewRequestWithContext(ctx, http.MethodGet, url, nil)
	if err != nil {
		return nil, fmt.Errorf("failed to create request: %w", err)
	}

	req.Header.Set("User-Agent", UserAgent)
	req.Header.Set("Accept", "application/geo+json")

	client := http.DefaultClient
	resp, err := client.Do(req)
	if err != nil {
		return nil, fmt.Errorf("failed to make request to %s: %w", url, err)
	}
	defer resp.Body.Close()

	if resp.StatusCode != http.StatusOK {
		body, _ := io.ReadAll(resp.Body)
		return nil, fmt.Errorf("HTTP error %d: %s", resp.StatusCode, string(body))
	}

	var result T
	if err := json.NewDecoder(resp.Body).Decode(&result); err != nil {
		return nil, fmt.Errorf("failed to decode response: %w", err)
	}

	return &result, nil
}
```